**Q: I'm an admin about to turn on "Enforce SSO for Claude.ai" for our Claude for Education account. Does it delete the accounts of people we haven't added to our SSO app?**

It deletes nothing, but it does lock those people out. Once "Enforce SSO for Claude.ai" is enabled, users who hold Free, Pro, or Team accounts under their university email and are not added to your single sign-on (SSO) application can no longer access those accounts. The accounts still exist. They become unreachable because the user has no way to log in via SSO. By contrast, users you have added to the SSO application keep access to their existing Free, Pro, or Team accounts.